To bring back previews, attachments, the Changes pane, and copied plugins on an SSH host, an administrator should ask the Claude Desktop user for the exact wording on screen. A message such as "Image and document previews, file attachments, the Changes pane, and your computer's plugins are off." is followed by a second sentence, and matching that sentence identifies the remedy for the SFTP problem. Applying the remedy isn't the last step: have the user quit Claude Desktop, open it again, and begin a new SSH remote session.